Priya is adding a cart widget to her online store's connector for Claude. When a new copy loads in the conversation, she wants it both to make itself known and to find out which copies are already there.

In the MCP App supersession pattern, copies talk over a named `BroadcastChannel` with two message types. On announcing, a widget posts `hello` and then `born`, each carrying its instance ID and server-minted key (`orderKey` and `seq`). Any sibling that receives a `hello` answers with a `born` message of its own. In TypeScript:

```ts
const channel = new BroadcastChannel("my-app-cart-supersede");

function announce() {
  channel.postMessage({ type: "hello", instanceId, orderKey, seq });
  channel.postMessage({ type: "born", instanceId, orderKey, seq });
}

// Inside channel.onmessage, once this widget's key is finalized:
if (msg.type === "hello") {
  channel.postMessage({ type: "born", instanceId, orderKey, seq });
}
```

The replies give the newcomer the keys of the loaded copies that announced before it.